**Q: I'm a front-end developer building a custom storefront on Subbly. Which part of the Subbly plugin for Claude helps with wiring up the cart, and what does it cover?**

That is `subbly-cart-and-checkout`, one of the components of the Subbly Ecommerce Toolkit plugin in the Claude marketplace. Its job is helping you write storefront code for the Subbly cart and checkout. According to its description, this includes loading Subbly's hosted cart widget, SubblyCart.js, and adding items to the cart with `useSubblyCart`. The kinds of items it names for adding to the cart are products, plans, variants, bundles and surveys.